# Handover letter: the Claude Academy roster join

Welcome, Ines. You are inheriting the script that matches our member roster with Claude Academy course records. Here is what to know before you run it.

**What it reads.** The script calls `GET /v1/organizations/academy/enrollments` in the Admin API. Each item is an enrollment, which describes where one member stands in one course. A member can hold at most one per course. The list is limited to current members and to enrollments that count toward our organization, so people who have left won't be in it.

**How the join works.** The `actor` object identifies whose enrollment it is. When `actor.type` is `user_actor`, `actor.user_id` holds the member's user ID, the same value that the List members call returns, and that is our join key. Both `actor.user_id` and `actor.email_address` belong to `user_actor` only. Anthropic can add other actor types, so the script checks the type first and sets other rows aside.

**Which key to use.** Create it in claude.ai, inside the Claude Enterprise organization whose enrollments you want. It must be an active Enterprise Admin API key with the `read:academy` scope. The usual mistakes look like this:

- Your Developer API key or a Console Admin API key returns 401. So does a key that was disabled or deleted, or one that lost characters when it was pasted.
- A key without the scope returns 403 with `Missing required scopes. Got: {scopes} Needed: {scopes}`. Create a key that has `read:academy`.
- A key from an organization that isn't a Claude Enterprise organization returns 400 with `this endpoint is not supported for this organization type`.
- A parent organization's key returns 404. An organization with HIPAA readiness enabled gets the same 404, so check both.